**Schema with `nullable` rejected by Claude Sonnet 5.6**

*The same schema is accepted by Claude Sonnet 5.5. Some fields are marked `nullable`. Why does the newer model give me a 400?*

`nullable` isn't a JSON Schema keyword. With structured outputs or strict tool use, Claude Sonnet 5.6 returns a 400 error for most keywords outside JSON Schema, and acceptance on Claude Sonnet 5.5 doesn't carry forward. Go through your output schemas and strict tool schemas, and remove or replace `nullable` along with any other nonstandard keyword. When the edit alters a tool definition, roll it out in new conversations, because changing tools ahead of a returned thinking block can cause a "bound to a different conversation" 400 error on Claude Sonnet 5.6.